A graduate student, Wen, works on a Linux lab machine whose home directory is mounted over the network. An hour into a Claude Code session the program dies, and the shell prints only `Bus error`. Wen had assumed that a program no longer needs its file once it has started.

Claude Code does still need it. A running session reads parts of the Claude Code executable from disk as it works, not only at startup. If that file becomes unreadable mid-session, for example because it was truncated or deleted on network storage, the session crashes. On Linux, the shell reports the crash as a `Bus error`.

Wen should ask the lab administrator whether the executable was replaced or removed during the session. The lasting fix is a layout in which each session's executable stays readable until the session ends, such as installing it on each machine's local disk.